A student contributor finds two likely branches in anthropics/anthropic-sdk-csharp, the official C# SDK for the Claude API, and can't tell which should receive his pull request. His draft also lists dozens of files he never opened.

The repository's CLAUDE.md answers both puzzles. Pull requests target the default branch, which is `main` on the public repo. The other branch, `next`, belongs to release automation. Contributors shouldn't open PRs against `next` or push to it, because a commit that lands there outside the release flow breaks the sync.

The surprise file list is the typical sign of a stale base, which shows up as dozens of unrelated "changed" files. He should rebase onto the current default branch before asking for review.